**What the `compact_20260112` edit does for tool runners**

The `compact_20260112` edit, passed in a Claude API request's `context_management` parameter, turns on server-side compaction at a token threshold and works with an SDK tool runner. Compaction then happens on Anthropic's servers rather than in the client. Five tool runners depend on this route because they don't support client-side `compaction_control`: Python (v1.0 and later), C#, Go, Java and PHP.